**Does `cleanupPeriodDays` also purge my Postgres transcripts?**

*I set the CLI's `cleanupPeriodDays` and assumed that covered everything, including the sessions I keep in Postgres through the Claude Agent SDK for Python. True?*

No, those are two separate places with separate cleanup. The CLI's `cleanupPeriodDays` setting sweeps the local-disk transcripts under `CLAUDE_CONFIG_DIR`, and it does so independently of the database. The rows written by the SDK's Postgres reference session store, `PostgresSessionStore`, are not part of that sweep, and the adapter never deletes them by itself. To expire the database copies, schedule `DELETE FROM claude_session_store WHERE mtime < $cutoff` or partition the table by `mtime`. To remove a particular session through the store, invoke `delete_session_via_store()` from the SDK.